Verifying that an opening message reached a new Claude Managed Agents (beta) session cannot be done from the create response, which does not echo `initial_events`, the events supplied at creation. The message is found in the session's event list. In the Python SDK, code looks for events whose `type` is `"user.message"`, walks each one's `content`, and reads `block.text` wherever `block.type` is `"text"`. The events come from iterating `client.beta.sessions.events.list(seeded_session.id)`, where `seeded_session` is the created session. On Amazon Bedrock, such samples mostly need modification.